Picture a self-hosted Claude Managed Agents deployment, where you run both the service and the sandboxes, with two environments on one server. A worker that polls for the first environment's work presents a credential that covers that environment's work queue and its sessions. The second environment's queue and sessions fall outside that credential's scope. The credential in question is the environment key, which always applies to a single environment and is held by the workers that poll your server.